A genealogy service uses Claude to turn old parish records into family summaries, and a second model grades each result. Asked what a complete test pass would take, the developer answered with one number: the average tokens per record.

An estimate for an eval of a Claude API app needs three parts, all computed from a pilot, which is a small trial run through the real runner:

1. Tokens per case, measured. The count includes input and output, and because a model does the grading here, it also includes the judge's input and output.
2. Dollars per full run, found by multiplying tokens by the per-token prices of the provider the app uses.
3. Wall-clock time per full run.

The token figure is reported as `min / median / max` per case. A mean on its own would conceal how far a two-line baptism entry sits from a long estate inventory.